The `user_profile` object is what the Claude API sends back after you create a user profile for an end customer. Its `type` is `"user_profile"` and its `id` starts with `uprof_`. It also includes `name`, `access_type`, `external_user_details`, `metadata`, `programs`, `enforcement_status` (such as `"unrestricted"`), `enforcement_actions`, `created_at` and `updated_at`. Save the `id` on your customer record so that every service instance reads it from there instead of creating a user profile of its own. Part of a response looks like this:

```json
{
  "type": "user_profile",
  "id": "uprof_011CZkZCu8hGbp5mYRQgUmz9",
  "access_type": "passthrough",
  "enforcement_status": "unrestricted",
  "enforcement_actions": []
}
```